Rashid handles IT support at a company where outbound traffic passes through a proxy. Several engineers file tickets saying that speaking their prompts to Claude Code fails at the office. One pastes `Dictation error: Couldn’t connect to the speech service`, and another pastes a line beginning `Dictation error: WebSocket error:`.

Claude Code voice dictation doesn't process audio locally. It streams the recording to Anthropic's servers for transcription, so it depends on a connection across the company network. When either message appears behind a proxy, the thing to check for is a certificate error such as `unable to get local issuer certificate`. If Rashid finds one, he is looking at the case of dictation failing behind a TLS-inspecting proxy, and he can direct his troubleshooting to that certificate problem.